**When the winner misses the quality bar at the last step**

A Claude API configuration can come out fastest during an eval-based latency search and then fall short when measured afresh. Two failures disqualify it at that point: missing the quality bar, and exceeding the limit set on the second wait (a wait tracked besides the one being shortened). The search does not report the failed configuration as its result. It moves to the next configuration tied with it, or to the next eligible one, and runs that candidate again. This substitution belongs to the final re-run stage.